**I'm new to using Claude at work. What kind of information does its memory try to keep track of?**

Memory in the Claude app, which Anthropic introduced on September 11, 2025, focuses on learning your professional context and work patterns. That covers things like your team's processes, client needs, project details and priorities. Anthropic illustrated the idea with three cases. A sales team keeps client context from one deal to the next, a product team maintains its specifications across sprints, and an executive tracks initiatives without constantly rebuilding the context for Claude.